**Version guide: Claude Code configuration behavior that differs between releases**

When the same configuration behaves differently on two machines, compare their Claude Code versions against these boundaries.

**2.1.196 through 2.1.199.** Started in your home directory or outside a git repository, these versions treated your own `.claude/settings.local.json` as repository-supplied. The result was the warning "this workspace has not been trusted", with the file's `permissions.allow` or `permissions.additionalDirectories` entries left unapplied.

**v2.1.200 and later.** Move to one of these versions if the warning names `.claude/settings.local.json` and you started in one of those two kinds of location.

**v2.1.207 and later.** Outside a git repository, a newer version isn't sufficient for a folder you haven't trusted. Working out that the folder has no enclosing repository means running git, and Claude Code holds that check until you accept the trust dialog. Run `claude` in the folder and accept it. The wait doesn't apply to your home directory or to any other configuration home, which are exempt.

**Before and from v2.1.257.** Earlier versions accepted a reachable network path as a working directory. Claude Code now refuses paths such as `\\server\share`. On Windows, replace the UNC path with a mapped drive letter supplied at launch, for example in PowerShell:

```powershell
net use Z: \\server\share
claude --add-dir Z:\
```

Adding the drive letter after the session has started isn't equivalent, as a drive letter added mid-session does not yet carry remote-read trust.